Mei sells industrial pumps, and a wrong figure in an email to a buyer can cost her a deal. She likes the idea of an assistant writing first versions of her replies, but she wonders where such a reply ends up once it is written, and whether it goes out before she has read it.

With Claude for Outlook, the Claude add-in for the Outlook inbox and calendar, a drafted reply is not sent. Anthropic states it in one line: "Drafts stay unsent in the compose pane." The compose pane is the part of Outlook where a message is written. A reply that Claude drafts for Mei waits there, so she can check the figures in it before it goes to the buyer.